Three screens in a math tutoring app use Claude through the Messages API, and each needs something different during a wait. The student view streams answers, but it sits blank while Claude thinks. The teacher view should reveal how Claude reasoned. A research view that calls tools needs only the notes between those calls.

For the student view, thinking titles are the match. These beta status lines say what Claude is working on, and they suit streamed responses where users wait without text and need a status, not the reasoning. The developer streams the request with `thinking.display` set to `"titles"` and the header `thinking-display-titles-2026-12-01`.

The teacher view calls for a summary of the thinking, because the goal there is to show the reasoning. The research view calls for progress updates, which give just the notes between tool calls.